**Q: We've had a long thread going with Claude about a release, and our admin added Vercel to Claude Tag halfway through it. Do we have to abandon the thread and start over to get deployment logs?**

No, you can stay in the thread. In Claude Tag, new threads pick up a newly added connector such as Vercel on their own, while in an existing thread you ask Claude to use the service by name. For example:

```text
@Claude use Vercel to check the deployment logs
```

The Vercel connector has to be on in that channel. To confirm it is live, start a new thread there and ask `@Claude what can you access from this channel?`, then look for Vercel in the list.